**Quick one: if I mislabel a linked AWS account as customer use in the EFS application, can I edit it afterward?**

Possibly not on your own. In the application for Enterprise Frontier Safeguards (EFS, in beta), the Verification Portal can ask whether a cloud account you link is for internal use or customer use, and changing that answer later can take a support request.

Confirm how each account is really used before you link it. The distinction carries weight in this program: products for people outside your company count as **Customer use**, and the data retention exemption, which lets organizations with Legacy zero data retention use supported Covered Models (models that require data retention), covers only internal-use organizations.